A product manager at a plant identification app worries that three weeks are missing from the history of Anthropic staff viewing the app's content, because the audit interface was off while the team reorganized its accounts. Nothing was lost. With Access Transparency enabled, Anthropic records each human view of covered content whether or not the Compliance API is on. Turning the Compliance API off blocks the organization from reading the events; it doesn't stop them from being written. The fix is to turn the Compliance API back on and query the Activity Feed with `activity_types[]=anthropic_access`. The feed then returns the events from the period when it was off. If the developer plans to read with an Admin API key, it has to be one created after the Compliance API was turned on.